**Q: Local Playwright MCP server won't connect in Claude Code. How do I see the actual error?**

Run the server's configured command yourself in a terminal. A stdio MCP server is a program that Claude Code runs as a local process, so launching it by hand exposes the underlying error. For the Playwright server:

```bash
npx -y @playwright/mcp@latest
```

There are two outcomes. If the command fails, its message names what is missing, such as Node.js or a browser.

If it starts and sits waiting for input, the server itself works. In that case, run `claude mcp get <name>` and confirm that the command Claude Code has stored matches the one you just ran. The same test applies to any stdio server, using that server's own command.